Seven platforms let an application report a Claude tool call as running and send its outcome afterward: the Claude API, Amazon Bedrock, Amazon Bedrock (bedrock-runtime), Claude Platform on AWS, Claude Models on Google Cloud (Anthropic managed), Claude Models on Google Cloud (Google managed) and Microsoft Foundry. All seven have it as stable, on select models. On bedrock-runtime it requires InvokeModel, since Converse isn't supported, and AWS GovCloud is excluded. This Messages API capability is named async tools.